**Create a version gave me a `413`, and on another day a `429`. Is anything half-saved that I need to look for?**

Not from those requests. A Plugins API upload request that returns `400`, `401`, `403` or `413` stored nothing, so correct the cause before you send it again. A `429` also stored nothing: wait for the time in the `retry-after` header and then resend.

Both readings describe a single HTTP request. By default the SDK retries failed requests by itself, so one call in your code can send the upload several times and report only the last response. An earlier attempt might have been stored even when the final status means that nothing was. After a final `429` from a client with retries on, find out whether the upload was stored before you resend.